**Parent-level `read:analytics` keys: who is counted**

A `read:analytics` key created at the parent organization level makes both endpoints of Claude's beta Usage and Cost Analytics API sum usage or cost over the child organizations, meaning those linked under the parent. Membership is evaluated when the request is made. Current children contribute even their usage from before joining, and departed organizations contribute nothing. Children with HIPAA readiness enabled are left out too, and the response doesn't signal that omission in any way.